**Q: I like `/code-review`, but I want it to run only when I type it. How do I keep Claude from kicking it off without losing the command?**

Add a `skillOverrides` entry to a Claude Code settings file such as `~/.claude/settings.json`:

```json
{
  "skillOverrides": {
    "code-review": "user-invocable-only"
  }
}
```

Without this entry, Claude can start the review when you ask in plain language for a review of your changes, and a session-scoped scheduled task with `/code-review` as its prompt can start it too. The `user-invocable-only` value stops both Claude and scheduled tasks from starting the review, while `/code-review` remains available for you to type at the prompt.